**Q: Kill switch for Claude in Slack across our entire org, DMs included?**

Use **Enable Claude Tag in Slack**. It sits at the top of `claude.ai/admin-settings/claude-tag`, the admin page for Claude Tag (the feature that runs `@Claude` in Slack). Turn it off and Claude is off for the whole Claude organization, in every channel and in direct messages.

Don't confuse it with **Respond in channels**, the Team plan switch on the **Slack** page. That one stops Claude in channels only, and one-to-one direct messages from members with a connected Claude account carry on. For a full stop that includes direct messages, **Enable Claude Tag in Slack** is the switch to turn off.